**Q: We've done outbound sales for years, and I'm assuming Clay in Claude only looks up contact details and leaves the email writing to me. Is that right?**

No, drafting is part of it too. According to Clay's listing in the Claude marketplace, Clay in Claude covers three tasks: researching target accounts, surfacing contact info that the listing describes as "verified, enriched", and drafting personalized outreach. The listing says all three take place within Claude. It also names the resources behind that work, which are Clay's contact databases, its enrichment providers and its AI agents. Contact lookup is therefore the middle task of the three, listed between account research and the outreach draft.